**Per-case LLM auditor: batch all cases into one prompt, or not? Claude API eval, about 900 cases.**

Not batched. Each case goes to its own isolated model call with a tight audit prompt, and each call returns a structured verdict, such as JSON with flags and an overall rating of `"ok"`, `"review"` or `"broken"`. You then aggregate the verdicts across the set. This is the third tier of a case-set audit, meant for sets beyond a few hundred items, so 900 qualifies. Cost grows with the set at roughly one cheap-model call per case, or about 900 calls here. If you are auditing for someone else, offer the run explicitly with a cost estimate and ask before starting it.